Four kinds of cost-cutting change on the Claude API share a prerequisite: a model switch, an edit to conversation history, an edit to `system` and an edit to `tools`. For each, the developer first needs to know whether the model involved runs the preserved thinking check, and what happens on that particular model if the check fails. Both answers are given per model on Anthropic's Preserved thinking page, which should be fetched while the change is still on the shortlist and before its diff is proposed.